**Q: I exported a `.reg` file from Claude Desktop and rolled it out, and now each user gets asked to allow a gateway address after signing in to Claude for Government. What did I miss?**

Check the line in square brackets in that file. When the values are under `HKEY_CURRENT_USER`, Claude Desktop asks each user to allow the gateway address (the address Claude for Government sends the app to use for model inference) after sign-in. Before deploying a `.reg` file from the **Export** menu of the app's configuration window, confirm that the bracketed line names `HKEY_LOCAL_MACHINE`, and change it if it does not:

```text
[HKEY_LOCAL_MACHINE\SOFTWARE\Policies\Claude]
```

Also make sure the file sets `bootstrapUrl`, `disableDeploymentModeChooser`, and `deploymentMode`.